Marcus is an executive assistant who installed a board memo playbook in Claude Cowork last quarter and can no longer remember exactly what it was called. He has a memo due Friday and wonders whether he must look up the name before asking for a draft.

He doesn't need to. The playbook is a skill, a reusable folder of files that teaches Claude how to do a particular kind of work, and skills in Claude Cowork do not have to be invoked by name. Claude notices when a task matches a skill that is installed and loads it automatically, at the moment it is needed. Marcus can simply ask for the board memo.

Naming the skill remains an option whenever he wants to be explicit. He can write, for example, "use the board memo drafting skill."